**Q: Why does the corporate-legal plugin care so much about what my company does, and do I have to write it all out?**

The cold-start interview skill in Anthropic's corporate-legal plugin (anthropics/claude-for-legal) calls the question of what your company does "the single most important context." Its reasoning is that a SaaS vendor's playbook, a hardware distributor's playbook and a services firm's playbook are completely different. Typing a long description isn't required. You can paste a link to the company website, its "about" page, its Wikipedia article or its latest 10-K. A single sentence also works if it says what you sell, to whom, and how: direct sales, channel, marketplace or subscription.